**What happens when a rate is missing, provisional or set twice**

If no labor, burden or margin rate exists, only the lines depending on it are blocked and named; the remaining quote is produced. That is the last of four cases in Claude for Manufacturing's `quote-build` skill. Above it, a placeholder in `## Plant rates` (or an older profile's `### Commercial rates`) is used with a label, and a confirmed rate there is used unlabelled. First place goes to `MFG_LABOR_RATE`, `MFG_BURDEN_RATE` and `MFG_MARGIN_RULES`, checked by name and never printed; a stored duplicate is mentioned as also held, without its value. Rates are neither requested per run nor invented.